**URLs from web_search and web_fetch results**

Two tools, web_search and web_fetch, produce results that can contribute URLs for a Claude Managed Agents agent to fetch. A Terraform user who wants to see which of the two contributes reads a single read-only attribute, and a null there means it was not set and both are allowed. In the `anthropic_beta_agent` data source of the public beta Anthropic Terraform provider, that attribute is `server_tool_results`, nested under `tools.agent_toolset_20260401.configs.web_fetch.url_sources`.